**I re-pulled our Claude Enterprise cost report for November 2026, and the total is higher than the copy I saved weeks ago. Finance is asking whether we were billed extra. What do I tell them?**

A reporting change can explain it. As of December 22, 2026, Claude Enterprise cost and usage reports show some costs during the month, where previously those costs appeared after the month closed. These aren't new charges. The consequence is that totals for November and December 2026 can come out higher than in reports saved earlier. To bring your records in line, request both months again and replace the rows you stored with the fresh ones.